Claude Desktop on third-party (3P), the deployment mode that uses an inference provider the organization configures, has the same code execution sandbox as standard Claude Desktop: a local virtual machine (VM). In tasks, shell commands run in a hardened VM, file access is scoped to your allowed folders, and web fetches are scoped to your egress allowlist.